# Decision guide: which endpoint creates a Claude dream?

The Dreams API (beta, research preview) runs asynchronous jobs that reorganize a memory store using past sessions. A create request can go through the Claude API, Claude Platform on AWS, or Google Cloud (Anthropic managed). In all three curl forms the JSON body carries `inputs` and `model`, and these headers are the same:

```bash
-H 'Content-Type: application/json' \
-H 'anthropic-version: 2026-10-21' \
-H 'anthropic-beta: dreaming-2026-04-21'
```

The URL, the credential and the place where the workspace ID goes are what differ.

**Calling with an Anthropic API key.** Use the Claude API directly, with the key as a bearer token:

```bash
curl https://api.anthropic.com/v1/dreams \
    -H "Authorization: Bearer $ANTHROPIC_API_KEY"
```

**Working on Claude Platform on AWS.** The host includes the region, curl signs the call with SigV4, and both the session token and the workspace ID are headers:

```bash
curl https://aws-external-anthropic.$AWS_REGION.api.aws/v1/dreams \
    --aws-sigv4 "aws:amz:$AWS_REGION:aws-external-anthropic" \
    --user "$AWS_ACCESS_KEY_ID:$AWS_SECRET_ACCESS_KEY" \
    -H "x-amz-security-token: $AWS_SESSION_TOKEN" \
    -H "anthropic-workspace-id: $ANTHROPIC_AWS_WORKSPACE_ID"
```

**Working on Google Cloud, Anthropic managed.** The project and workspace IDs are path segments, the location is `global`, and the bearer token comes from gcloud:

```bash
curl https://claude.googleapis.com/v1/projects/$ANTHROPIC_GOOGLE_CLOUD_PROJECT/locations/global/workspaces/$ANTHROPIC_GOOGLE_CLOUD_WORKSPACE_ID/invoke/v1/dreams \
    -H "Authorization: Bearer $(gcloud auth application-default print-access-token)"
```

Each fragment still needs the three shared headers and a `-d` body. That body's `inputs` array must have exactly one `memory_store` entry and exactly one `sessions` entry, and the store and the sessions must be in the same workspace as the dream.